When a Claude Platform eval subtracts points for missteps, compare the size of those deductions with what success earns. If an attempt that stumbles along the way loses more than success pays, a model that takes no action comes out ahead of one that tries. The partial-credit and penalty scheme has then made a degenerate policy optimal, which is a grader-design fault that a sound eval must avoid.